**I just installed `privacy-legal` from Claude for Legal. What do I run first, and should I gather anything beforehand?**

Begin with the cold-start interview:

```
/privacy-legal:cold-start-interview
```

The plugin asks whether your team is a controller or a processor, which regulations actually apply to you, and what you will and won't agree to in a data processing agreement (DPA). After that it reads three seed documents: your privacy policy, your DPA template and one privacy impact assessment (PIA) that you're happy with. From those it learns your real positions and your house style.

Have three things ready before you start: your public privacy policy URL, your standard DPA and one reference PIA.